**Five misconceptions about Managed Agents domain lists**

The `allowed_domains` and `blocked_domains` lists decide which hosts the `web_search` and `web_fetch` tools of a Claude Managed Agents agent can or cannot reach (beta header `managed-agents-2026-04-01`). These beliefs about them are wrong.

**"Subdomains need a wildcard."** The entry `example.com` matches that host and everything beneath it, including `docs.example.com`. Writing `*.example.com` gets the request rejected.

**"The `www.` form is the same site."** A leading `www.` is an ordinary subdomain. `www.example.com` and `example.com` are separate entries, and only the bare one covers both. Coverage never runs upward or sideways, so `docs.example.com` reaches neither `example.com` nor `api.example.com`. Letter case plays no part in the comparison.

**"A suffix covers a whole country or registry."** `gov.uk`, `co.uk` and `com` are refused, as is a one-label name like `intranet`. A full domain such as `example.co.uk` is required. Names with non-ASCII characters must be converted to their `xn--` (Punycode) form first.

**"An empty list switches the filter off."** It triggers an error that includes `allowed_domains: Empty list of domains is ambiguous. Provide at least one domain or null.` Omitting the field or sending `null` is how a tool goes without its own restriction.

**"A path pins search to one folder precisely."** `web_search` does accept a suffix such as `example.com/blog`, but the search provider reads it as a URL pattern, not as a strict host rule. Plain hostnames are the preferred choice.